**`always_ask`, `auto`, and the pause they can produce**

`always_ask` is a Claude Managed Agents permission policy under which a tool call pauses for approval. The `auto` policy pauses a call as well when it reaches no determination. Either way, the client resumes the call by sending `user.tool_confirmation`, copying the paused event's `id` into `tool_use_id` and setting `result` to `"allow"` or `"deny"`.

```python
client.beta.sessions.events.send(
    session_id=session.id,
    events=[{"type": "user.tool_confirmation", "tool_use_id": event.id, "result": "deny"}],
)
```

The Python example sends `"deny"`, which is the right answer for a run that has no one watching it.